**The API names the shape, something else finds the line**

Knowing what kind of edit broke a conversation on Claude Fable 5.1 does not yet identify the statement that made it. The Claude API's diagnosis names the shape of an edit that breaks preserved thinking, where `thinking` blocks stop matching altered history. Tying that shape to a line of code takes two other tools, which also belong ahead of paid replays because they narrow the search: diffing successive request bodies, and reading the application code that assembles them.